**Notion media blocks: `image`, `video`, `audio`, `file` and `pdf`**

The `image`, `video`, `audio`, `file` and `pdf` blocks in the Notion API come in two forms, one external and one hosted by Notion:

```
{type:"external", external:{url}, caption}
{type:"file", file:{url, expiry_time}}
```

Notion-hosted (`file`) URLs expire after about 1 hour, so the block has to be re-fetched. When one of these blocks is created, only `external` is accepted. The notion-api skill in Anthropic's claude-tag-plugins repository gives both warnings.